# Worked example: waiting on a migration from another Claude Code session

Priya has two terminals open on one machine, both running Claude Code v2.1.236 or later, which idle notices require in both sessions. One runs a long database migration, and she writes code in the other.

**Naming the target.** A session answers to the name set with `/rename` or the `--name` flag. Without one, Claude Code picks a name itself; for an interactive session, that is the name shown in listings of running sessions. Priya sets her own in the migration terminal:

```text
/rename migration
```

**Asking.** In the coding terminal she types:

```text
Tell me when the migration session finishes what it's working on
```

Claude subscribes using the `notify_when_idle` input of `SendMessage`. It can send that input alone or add it to a message it is already sending. The request is for one notice when the migration session next exits or goes idle, meaning a turn has ended with nothing queued.

**Addressing.** Only one live session is called `migration`, so the name alone is a sufficient address. Had several sessions shared it, or had Claude Code been unable to check everywhere her sessions run, Claude would add a short identifier to each row of its listing and address the target with that identifier.

**A reduced result.** Suppose the migration session's inbound control, its rule for incoming cross-session messages, is `hold`. The notice still arrives but lacks its one-line status. With `hold` in the coding session instead, Priya sees the notice in her transcript, but it isn't delivered to Claude.

**A very long run.** After 12 hours without a notice, Claude Code ends the subscription and tells Claude, which then stops waiting.